**Q: I'm working through Anthropic's single-agent-loop-kit and some rows have a verdict like `merge:orders`. What does that mean, and when does it apply?**

A verdict of the form `merge:<other>` sends that row to step 2 of the kit's skill, "Merge two subagents" (`skill/steps/02-merge.md`). The kit is Anthropic's reference implementation for moving a multi-agent system, meaning a router or orchestrator in front of specialist subagents, toward one agent loop. The merge step is meant for two subagents that chain on each other's output, read the same data, or run together in most traces. The `<other>` part names the partner, so `merge:orders` pairs this subagent with the orders subagent. The step handles one pair at a time.